**Why a scoped `ask` rule can fail on older Claude Desktop builds**

A tool can run with no prompt even though an administrator wrote an `ask` entry for `Bash(curl *)`. This happens on Claude Desktop builds older than v1.37937.0, which discard such an entry as an unknown tool, so the rollout should wait until every install is on that release. Support for argument-scoped Claude Code permission rules, `Edit(**/*.env)` being another example, came on 2026-08-25 alongside the existing bare tool names. In that release `WebFetch` and `WebSearch` accepted only their bare names, and unusable rules are dropped with a configuration error. The managed configuration key that takes these entries is `builtinToolPolicy`.